Contractual clocks vary from one customer to the next, contacts vary too, and no customer may show up in a notification addressed to another. When a single nonconformance reaches several customers, each therefore gets its own containment entries and its own notification, with nothing combined. The `ncr-writeup` skill in Anthropic's Claude for Manufacturing plugin follows this rule against merging.